An account manager is leaving a catering company on Friday, and her replacement is due to inherit the same email address. Daniel, who handles offboarding, wants to know whether taking her out of the company's Claude organization closes every door.

It does not, if the company uses Claude's plugin auto-connect, the beta announced on November 3, 2026 that connects members to admin-configured plugins at Claude login on eligible Team and Enterprise plans. Once someone leaves, Claude stops signing them in. Access that a connected service has already granted, however, lasts until it expires.

Anthropic therefore advises removing the departing person from that service too, and doing it before their email address is reused. The timing matters because auto-connect matches members by email. Daniel's checklist needs a separate removal for each connected service, completed before the replacement takes over the address.